**Listeners come before actions in a Zoom Contact Center integration**

Starting or fetching the channel UI, and handling engagement status transitions, is the last of four stages in a Zoom Contact Center integration. Ahead of it, the SDK context is initialized early, the channel service is obtained with listeners or delegates registered before any actions are taken, and authentication or login happens where it is required. This ordering is the lifecycle check in the Zoom plugin's Contact Center Web preflight runbook, published in Anthropic's knowledge-work-plugins GitHub repository.